Structs such as `WebSearchTool20260318Param` and `ToolBash20250124Param` are how the Anthropic Go SDK represents Anthropic-defined tools. Each name carries a version suffix and ends in `Param`. The `Name` and `Type` fields on these structs are `constant.*` types whose zero value marshals correctly, so an empty `{}` literal is a working declaration. The tool-search params are the exception, since their `Type` has to be set.

```go
{OfWebSearchTool20260318: &anthropic.WebSearchTool20260318Param{}},
```